**`429` and `5xx` retries belong in your own code**

`429` and `5xx` responses that have no string `error` call for a retry with backoff at the Claude Platform OAuth (beta) token and pushed authorization request (PAR) endpoints. Issue each retry from your application code, because an HTTP client's automatic retries might not run for such a response. If a `retry-after` header is present, wait at least that long. Two cases take precedence: a `501` isn't retried, and a refresh follows its own failure handling at any status.